After her company bought a small design studio, Priya, the IT lead, kept a spreadsheet of every Claude organization in the business. She wanted the studio's Team plan under the company too.

Her company uses centralized management, a beta on Enterprise plans that gives the parent organization (the company as a whole) its own console at admin.claude.com. The Organizations page there replaces her spreadsheet. It lists every child organization under the parent with its ID and type, for example Claude Enterprise, Claude Team, or Claude Platform.

To bring in the studio, Priya selects "Invite" under Merge organizations. Invites are self-serve for Claude Platform organizations and Team plans on one of the parent's verified domains. A Claude Enterprise organization has to go through the account team, and Claude Platform organizations bought through the AWS or Azure marketplace can't join a parent.